**Running the `kyc-screener` Cowork plugin's agent as a Managed Agent**

A team that knows the `kyc-screener` Cowork plugin and wants the same onboarding screening agent through `POST /v1/agents` can use a Managed Agent cookbook built from the same source as that plugin. Anthropic keeps it in the `anthropics/financial-services` GitHub repository, in the directory `managed-agent-cookbooks/kyc-screener`, where it is titled the KYC Screener managed-agent template.